**What sections ended up in the form Claude made in the Claude Academy workflow planner example?**

In the Workflow improvement planner example for Claude.ai, Claude created an artifact called the Nonprofit Workflow Improvement Assessment, a multi-step form with 10 sections:

1. Identification
2. Current state
3. Challenges
4. Inputs/outputs
5. Constraints
6. Technical details
7. Decision points
8. Metrics
9. Additional context
10. Review

The form documented a workflow improvement opportunity for a nonprofit. Its final section provided a formatted request capturing all the details entered along the way, ready to use with Claude for workflow improvement recommendations.